# Which Compliance API activity answers the question?

The Claude Compliance API returns many activity types from `GET /v1/compliance/activities`, and `activity_types[]` narrows the feed. This guide matches common questions about organization settings to the type to request.

| Question | Activity type |
|---|---|
| When was the unified Chat and Cowork experience turned on for the organization? | `org_chat_cowork_unified_enabled` |
| Was Claude Code data sharing enabled or disabled? | `org_claude_code_data_sharing_enabled`, `org_claude_code_data_sharing_disabled` |
| Did someone switch Claude Code Desktop on or off for the organization? | `org_claude_code_desktop_enabled`, `org_claude_code_desktop_disabled` |
| Did Claude Code managed settings move between one organization-wide settings document and group-based profiles? | `org_claude_code_managed_settings_mode_updated` |
| Did a profile stop applying through a group because the group was deleted? | `org_claude_code_managed_settings_assignment_deactivated` |

The first three rows are on/off settings. Data sharing and Desktop each use a pair of types, one per direction, so a full history needs both names in the filter. Records in these rows include an `actor` and two optional fields, `previous_value` and `current_value`, each a boolean or null.

The fourth row works differently. The serving mode of managed settings has a single activity type for a switch in either direction, and the record reports mode names instead of booleans.

Choose the last row only when the cause is a deleted group. A group with an assigned Claude Code managed-settings profile was removed, so the profile no longer applies through it. A replacement of the whole group-to-profile list is a separate type, `org_claude_code_managed_settings_assignments_updated`.